**Can I open my current Claude Code chat in my own text editor? I'm in fullscreen mode.**

You can, from transcript mode, the conversation review view in Claude Code's fullscreen rendering (a research preview). Press `Ctrl+o` at the prompt to enter transcript mode, and then press `v`. Claude Code saves the conversation to a temporary file and opens that file in the editor named by `$VISUAL` or `$EDITOR`.

The order matters, because `v` does this only once you're in transcript mode. It's one way to get the text out of the alternate screen buffer, where fullscreen rendering draws the conversation and where your terminal's `Cmd+f` and tmux search can't reach it.